**Opportunities and challenges of AI in Anthropic's retail guide**

Anthropic's Enterprise AI Transformation Guide for Retail says leaders must understand both the opportunities and the challenges of AI. The opportunities it names are significant productivity gains, inventory efficiency improvements that reduce markdowns, personalized customer experiences that increase conversion and lifetime value, and operational efficiency across customer service and content creation. The challenges it names are technology integration complexity across fragmented systems, customer privacy considerations, maintaining brand voice and quality standards, and building AI capabilities in organizations without deep technical expertise.